A language-tutoring product has long conversations in which a cheap model chats with the learner and sometimes asks a smarter model how to steer the lesson. The developer wants the smarter model's prompt kept for reuse, and learners often pause for twenty minutes.

The product uses the Claude API's advisor tool (beta), where an executor model consults an advisor model. The optional `caching` field on the tool definition is cache control for the advisor's own prompt. It has the same shape as a cache breakpoint: `"caching": {"type": "ephemeral", "ttl": "5m"}`. The `ttl`, the entry's time to live, is `"5m"` or `"1h"` and defaults to `"5m"`. The longer value suits these pauses:

```json
{
  "type": "advisor_20260301",
  "name": "advisor",
  "model": "claude-opus-5-6",
  "caching": {"type": "ephemeral", "ttl": "1h"}
}
```